Effort changes are not the only decisions that call for a fresh caching health check while searching for a cheaper Claude configuration. Moving to a different model calls for one too. Skipping it leaves the team exposed to a silent invalidation that makes the new model look more costly than it is. A single verification at setup cannot cover later model choices, and one reason is the per-model scope of the Claude prompt cache.